**Briefing: Annotation Tools in the Zoom Plugin's cobrowse-sdk Skill**

The GitHub repository anthropics/knowledge-work-plugins contains a partner-built Zoom plugin in the directory `partner-built/zoom-plugin`. Its README describes it as "A Claude plugin for planning, building, and debugging Zoom integrations." According to the README, the plugin helps choose the right Zoom surface, shape implementations, debug failures, and route users into the right Zoom references without making them read the whole documentation tree first.

The plugin keeps its skills under the `skills/` directory, and one of them is `cobrowse-sdk`, which covers the Cobrowse SDK. Among that skill's examples is a short file titled "Annotation Tools", found at this path:

```
partner-built/zoom-plugin/skills/cobrowse-sdk/examples/annotations.md
```

In this example, annotation means drawing and highlighting. The file gives a single instruction about it: "Enable annotation settings during SDK initialization to allow drawing and highlighting." That sentence tells a developer when the settings are turned on, which is while the Cobrowse SDK is being initialized, and what they permit, which is the ability to draw and to highlight.

The Annotation Tools example includes no code and does not list the names of individual settings. It closes by pointing the reader to two references, labeled "Features (official)" and "API (official)". A developer who needs the exact annotation options therefore takes the timing from the skill's example and looks to those official references for the detail.